Kwame is writing a strict validator for the messages his TypeScript client receives. It keeps rejecting a server's "I need more input" reply because of one unfamiliar key, and he wonders which side is wrong.

The reply is an `InputRequiredResult` from the Model Context Protocol (MCP) 2026-07-28 schema, and extra keys are allowed:

```ts
interface InputRequiredResult {
  _meta?: ResultMetaObject;
  resultType: string;
  inputRequests?: InputRequests;
  requestState?: string;
  [key: string]: unknown;
}
```

The string `resultType` is the one required field, with the value `"input_required"` in the schema's examples. `inputRequests` (type `InputRequests`), the string `requestState` and `_meta` (type `ResultMetaObject`) are optional. The index signature `[key: string]: unknown` permits arbitrary additional keys.

Kwame loosens his validator to accept unknown keys and adds the check that at least one of `inputRequests` or `requestState` is present.